Not every verified delivery should make a self-hosted Claude Managed Agents worker (beta) drain its queue. The example Python webhook handler acts only when a session run has started. For everything else it answers with a success code, 200, and the body `{"status": "ignored"}`, then returns without touching the queue.

```python
if event.data.type != "session.status_run_started":
    return {"status": "ignored"}, 200
```

The `event` object comes from `client.beta.webhooks.unwrap()`, and the field that drives the decision is `event.data.type`.